Priya manages IT access at a logistics company. A team lead asks her who currently belongs to the "Dispatch" access group in their Claude organization, and her hand-kept spreadsheet is three months out of date. She wants the answer straight from the system.

The Claude API has an endpoint for this, List RBAC Group Members, which lists the members of one RBAC Group (RBAC stands for role-based access control). The request is a GET with the group's ID in the path:

```
GET /v1/organizations/rbac_groups/{rbac_group_id}/members
```

This endpoint belongs to the RBAC Groups API, and that API is available to Claude Enterprise organizations only. Priya's company is a Claude Enterprise organization, so she can use it. An organization that is not on Claude Enterprise cannot. The endpoint sits among the beta organization endpoints of the Claude API.